**Social media content from an impact report**

Social media content is one of the follow-up outputs that Claude can create from a finished impact report. Claude pulls out the 5-6 most compelling statistics and turns them into shareable posts. Each metric gets a short caption explaining why it matters, so donors can understand the nonprofit's impact quickly. A suitable request begins: "Pull out our 5-6 most compelling statistics and create social media posts."